An invoice-processing service has Claude return extracted fields in a fixed JSON shape. Its parser grabs the first content block of every response and decodes it, and now and then it fails on absent or half-finished data.

The service uses structured outputs, the Claude API feature that makes a response follow a schema sent in `output_config.format`. Two rules govern reading the result. Check `stop_reason`, the field that says why the response ended: when it is `end_turn`, the JSON is there to read. Then take it from the last `text` block. With any other stop reason, the JSON can be missing or incomplete. In Python, with `response` being the Messages API result:

```python
import json

def read_json(response):
    if response.stop_reason != "end_turn":
        raise ValueError(f"No reliable JSON: {response.stop_reason}")
    texts = [b.text for b in response.content if b.type == "text"]
    return json.loads(texts[-1])
```